**Q: I've been asked to switch off the extra tools Claude Desktop gives Claude in the Code tab. Is there a config I can start from, and will terminal users notice anything?**

Start from these managed settings, which deny Desktop's tool servers under the names the app assigns them:

```json
{
  "permissions": {
    "deny": [
      "mcp__ccd_*", "mcp__terminal", "mcp__scheduled-tasks",
      "mcp__Claude_Browser", "mcp__computer-use", "mcp__claude-in-chrome",
      "mcp__Claude_Code_iOS_Simulator", "mcp__mcp-registry", "mcp__visualize"
    ]
  }
}
```

Terminal users may well notice. The Claude Code CLI has built-in `computer-use` and `claude-in-chrome` servers, and if the CLI reads these same settings, Claude loses both of them there too. Also, if the machine has no managed settings so far, add `parentSettingsBehavior` with the value `"merge"`. Desktop can gain more servers later, and each new one needs a rule of its own.